**`/status` and `claude doctor` for checking managed settings**

`/status` and `claude doctor` are the two Claude Code commands that tell an administrator whether a managed policy is in force. Managed settings are the settings an organization deploys to every developer's machine. Run on the machine in question, `/status` shows which managed source Claude Code selected, and `claude doctor` lists what Claude Code dropped. Use the pair when a developer says a policy isn't applying, or to confirm that a rollout landed before you push it to the rest of the fleet.